Marta runs a small online bookshop and wants to try a sample Claude agent on the laptop that also holds her deployment scripts. She plans to launch it from her home folder.

The sample is Claude Platform's orchestration mode example, a single-file agent loop on the Claude API whose session-level switch makes the model hand work to parallel subagents by default. Its bash tool executes commands that the model writes, directly on the host, and nothing sandboxes them. The fan-out adds exposure, because several such agents run side by side; the Python version sets `MAX_CONCURRENT = 10`.

Marta should choose a directory and an environment that she is comfortable exposing, and run the file there. If she later adapts the code for anything beyond local experimentation, such as an automated job for the shop, sandboxing has to be added first.